`search_knowledge_base` is an example of a custom tool whose results reach Claude as citable `search_result` blocks. Its definition has a `name`, a `description` and an `input_schema`, and the Anthropic Python SDK receives it through the `tools` parameter of `client.messages.create` in the Messages API.

```python
client = Anthropic()

knowledge_base_tool = {
    "name": "search_knowledge_base",
    "description": "Search the company knowledge base for information",
    "input_schema": {
        "type": "object",
        "properties": {"query": {"type": "string", "description": "The search query"}},
        "required": ["query"],
    },
}

response = client.messages.create(
    model="claude-opus-5",
    max_tokens=1024,
    tools=[knowledge_base_tool],
    messages=[{"role": "user", "content": "How do I configure the timeout settings?"}],
)
```